# Code review: a Python tool loop that assumes one call

**Submitted code.** This fragment handles a Messages API response, `resp`. `HANDLERS` is a dict from tool names to the Python functions that do each tool's work.

```python
call = [b for b in resp.content if b.type == "tool_use"][0]
result = {"type": "tool_result", "tool_use_id": call.id}
result["content"] = HANDLERS[call.name](**call.input)
```

**Comment 1: only the first call is answered (blocking).** The `[0]` keeps the first `tool_use` block, which is Claude's request to run a tool, and drops any others. A response can hold several. With three calls in the response, this code sends back one result, two calls never receive theirs, and the API rejects the request. Keep the full list:

```python
calls = [b for b in resp.content if b.type == "tool_use"]
```

Then build a `tool_result` for every item in `calls`.

**Comment 2: the handler call is unguarded (blocking).** Once several calls run at the same time, one of them can fail while the rest succeed. Nothing here catches an exception, so a single failing handler stops the loop, and the successful results are lost along with it. Turn the failure into a result that Claude can read:

```python
def run_tool(call):
    result = {"type": "tool_result", "tool_use_id": call.id}
    try:
        result["content"] = HANDLERS[call.name](**call.input)
    except Exception as exc:
        result["content"] = f"{call.name} failed: {exc}"
        result["is_error"] = True
    return result
```

With this version, `run_tool` returns a block for successes and failures alike, so each entry in `calls` ends up with its answer and the loop continues.

**Verdict:** changes requested on both points.